Rate limits, costs, model routing and prompt length all turn on how many input tokens a request to Claude carries. A developer can learn that figure before sending and then manage limits and spending proactively, pick the model that should handle the request, or reshape the prompt to a target size. The Claude API provides it through token counting, whose method is `messages/count_tokens`. The figure is an estimate that can be slightly off from actual usage.